The propose-detectors step of the fraud-detection skill in Anthropic's anthropics/healthcare repository returns two kinds of proposal. One is a deterministic detector, a script stub for a pattern that SQL can find against a citable reference table. The other is an adjudicate-time check, a markdown file for a pattern that needs judgment but recurs often enough to write down. Both come from mining patterns that the 22 existing detectors don't cover.